A threaded reply under your Slack message, ending in a footer with the model's name and a **Configure** link, is the sign that Claude Tag is responding in a channel. Claude Tag is Claude working in Slack channels for organizations on a Team or Enterprise plan. To produce that reply, post a mention such as this one:

```text
@Claude summarize what this channel decided this week and list any open questions
```

A channel left out of the launch selection needs one step beforehand, which is running `/invite @Claude` there.